`client.files.upload()` in the Anthropic Python SDK takes a `file` argument, and like other request parameters for file uploads it can be passed in several forms. It accepts a `PathLike` object such as `pathlib.Path`, a tuple of `(filename, content, content_type)`, or a `BinaryIO` file-like object.

```python
from pathlib import Path
from anthropic import Anthropic

client = Anthropic()

# Upload using a file path
client.files.upload(
    file=Path("/path/to/file"),
)

# Upload using bytes
client.files.upload(
    file=("file.txt", b"my bytes", "text/plain"),
)
```